A privacy counsel at an online retailer is sorting a shared inbox. One message asks about website cookies, another asks whether data goes to other companies, and she wants a sensible way to group them before drafting replies.

The `/legal-response` command offers that grouping. It belongs to the legal-response skill of the Legal Productivity Plugin in Anthropic's knowledge-work-plugins GitHub repository, and it generates replies to common legal inquiries from configured templates. The skill divides privacy inquiries into five sub-categories:

- Cookie/tracking inquiry responses
- Privacy policy questions
- Data sharing practice inquiries
- Children's data inquiries
- Cross-border transfer questions

Her two messages fall under the first and the third. She starts a draft with:

```
/legal-response privacy
```

The inquiry type `privacy-inquiry` works as well. The command does not provide legal advice, and qualified legal professionals should review a generated response before it is sent.